**Q:** Digging into a traffic spike, I asked Claude's usage endpoint for a whole afternoon at `bucket_width=1m` and got back about an hour of data. What's capping it?

**A:** The default limit. At `1m` granularity, which is meant for minute-level analysis, `/v1/organizations/usage_report/messages` defaults to 60 time buckets, or one hour of one-minute intervals. The maximum is 1,440 buckets, which equals 24 hours. Set the `limit` query parameter higher, up to that maximum, or paginate: while `has_more` is `true`, pass the `next_page` value as `page` in the following request.

These limits apply to the usage endpoint of the legacy Usage and Cost API, available to Claude Console organizations with Admin API credentials. For new integrations, Anthropic points to the Usage and Cost Analytics API, which is in beta.